**Q: A tool runner loop died in production. From the trace alone, can I tell whether a Claude API request failed or the SDK's runner did?**

Yes, check `error.type` on the `anthropic.messages.tool_runner` span, which the Anthropic SDK emits for the Messages tool runner's loop. The attribute is set if the loop failed, and its value points to the cause. When a request ended the loop, `error.type` is that request's error type. When the runner itself failed, the value is `client_error`.

An error raised by a tool's code is a separate case: it sets the status `ERROR` on that tool's span, and the loop continues.